Finance wants a single number before a ticket-tagging tool for an IT help desk is tuned. The engineer's first instinct is to quote the price of one eval run on Claude, which would understate the bill many times over.

An eval hill-climb, meaning repeated rounds of changing the app and rerunning a fixed eval, is quoted by its total loop cost:

```
(N + 1) × R × $X
```

N is the number of planned rounds, and the extra 1 covers the baseline run taken before any change. R is the number of reps, or repetitions of the set. $X is the cost of one pass over the eval set at one rep. With six rounds, two reps and a pass measured at $15, the total is 7 × 2 × $15 = $210. The engineer presents that figure and asks what spending ceiling finance accepts.